Standards for evaluating creative work can be built from a practitioner's own descriptions of what they make, how they make it, and how they work. Producing those descriptions and turning them into standards applies the inner loop of the 4D Framework, Description and Discernment, to personal practice. In AI Fluency for Creative Work on Claude Academy, this is the job of the lesson that follows "The 4D Framework".